Twice a year, Helen tidies the dependency tree of her nonprofit's donation tool and asks why each package is installed. This time she finds `qs` in the lockfile. Nobody on the team imports it, and she traces it to an early copy of the Anthropic TypeScript SDK, which the tool uses to draft thank-you letters with Claude.

An SDK upgrade is the fix. Version 0.5.7 of anthropic-sdk-typescript, released on 2023-07-19, removed the `qs` dependency because it was unneeded. Once Helen raises the SDK to 0.5.7, that release does not pull `qs` in. If the package still appears in the lockfile after she reinstalls, she should look for another library in the project that asks for it.